A community theater's ticketing app, written in Ruby, uses Claude to draft show descriptions. Its volunteer developer wants each successful call's identifier in the logs. A friend who works in Python says to use `with_raw_response`, and the volunteer spends an evening hunting for the Ruby equivalent.

Ruby is the exception among the Anthropic SDKs. Every other SDK reads response headers with a raw-response accessor, but the Ruby SDK does it through middleware. That middleware is where a successful call's request ID, the value of the `request-id` header, is read. The same middleware reads other headers such as `anthropic-workspace-id` and `anthropic-organization-id`.

Error responses are simpler. When the Claude API returns one, the Ruby SDK error exposes the ID as `request_id`, ready to include in a message to Anthropic support.